**When a tool call in a Managed Agents session must be left alone**

Suppose an agent in Claude Managed Agents emits an `agent.custom_tool_use` event for a tool that runs a test suite on the client's machine. A Go event loop that executes every such call and posts back a result has a flaw, because some calls are to be neither executed nor answered. Skipping execution is only half of the rule, since a result must not go out for that call either. The loop recognizes these calls by reading the event's `evaluated_permission` first and finding the value `deny`.